**Keys for approving or refusing a held command**

`1` lets a held shell command run and `2` refuses it: these are the shortcuts for Proceed and Cancel in the Blast Radius mod for Claude Code. Users who prefer not to use the number keys can click either button, or Tab to one and hit Enter. One condition applies in narrow terminals, where Blast Radius draws its report in the band above the prompt. There the number keys register only if nothing has been typed in the input.